**We keep getting NDAs from huge companies that never match our form. How is Claude supposed to handle those under the commercial-legal plugin?**

The nda-review skill in Anthropic's claude-for-legal repository says that Fortune 500 counterparties generally won't negotiate NDAs, and it asks Claude to calibrate with that in mind. The skill sorts NDAs into GREEN, YELLOW and RED, where RED stops the NDA before anyone wastes time. With a large counterparty, Claude is to consider whether a RED flag is truly a deal-breaker or merely "different from our form". If the business relationship matters, the call becomes whether to accept the counterparty's paper. The skill's instruction on that decision is to escalate it: Claude is not to make it.